**Q: I filter on `claude_file_exported` to count downloads from Claude. One record equals one downloaded file, and that catches every download, right?**

Both assumptions are off. In the Compliance API's `GET /v1/compliance/activities` feed, `claude_file_exported` covers two situations: a file exported from Claude to an external storage destination, and a person using a Claude app to download a file from a chat's sandbox, whether the chat is their own or was shared with them. When several files are downloaded at once, that is a single activity, so counting records undercounts files. A file downloaded by its file ID is not logged as an export at all and appears as `claude_file_viewed` instead. Include that type too, bearing in mind that it also records a user viewing a file in Claude.ai.